**Paused workflow runs in Claude Managed Agents (beta)**

A paused dynamic workflow run is still an open run: it has a `workflow_run.created` event and no `workflow_run.status_ended`. Unlike a running run, it does not hold the session in the `running` status. A client loop that breaks when the session goes idle can therefore exit with paused runs left open. This applies to a run that your own interrupt paused, and the work is not done for as long as that run stays paused.